A cloud administrator named Ingrid runs her retail company's Claude workloads on Google Cloud (Anthropic managed). She signs in with the `gcloud` tool and wants to see the credentials in a vault, but she does not know where her project and workspace belong in the request.

For the beta List Credentials endpoint on Google Cloud (Anthropic managed), both go in the URL on `claude.googleapis.com`, under the `global` location, and the usual `/v1/vaults/{vault_id}/credentials` path follows `/invoke`:

```bash
curl https://claude.googleapis.com/v1/projects/$ANTHROPIC_GOOGLE_CLOUD_PROJECT/locations/global/workspaces/$ANTHROPIC_GOOGLE_CLOUD_WORKSPACE_ID/invoke/v1/vaults/$VAULT_ID/credentials \
    -H 'anthropic-version: 2026-10-21' \
    -H 'anthropic-beta: managed-agents-2026-04-01' \
    -H "Authorization: Bearer $(gcloud auth application-default print-access-token)"
```

The bearer token is the access token printed by `gcloud auth application-default print-access-token`. Ingrid sets the three variables for her project, workspace ID and vault ID, and keeps the `anthropic-version: 2026-10-21` and `anthropic-beta: managed-agents-2026-04-01` headers as shown.